An Office app that stops responding during Claude for M365 work on Windows is said to hang, and Event Viewer is the place to look for a record of it, under Windows Logs, then Application. The number to look for near the time of the problem is 1002. Microsoft has not published an official page that names this event, so reading event 1002 as a hang rests on a Microsoft Q&A community answer.